**How an outcome evaluation reports success, a rubric mismatch or an interrupt**

When the grader in a Claude Managed Agents outcome evaluation on Amazon Bedrock (beta) concludes that the rubric does not apply to the deliverables, the verdict is `failed`. If the user interrupts during the evaluation, the verdict is `interrupted`. Criteria that are met produce `satisfied`, after which the session goes idle. Each of these appears in the `result` field of the `span.outcome_evaluation_end` event and ends the evaluation cycles.